Two megabytes is the cutoff for inlining artifacts referenced by path in the claude-api skill's hillclimb eval reports (state schema v2). Below it, the build inlines the file as `data:`. A bigger file, for example a 6 MB screenshot, shows up as a download chip. Such paths are written relative to the flow root. A path is one of three accepted forms, alongside a `data:` URI and a URL, and all of them go in the `ref` field of an `Attachment`.